**How a person is identified on a Bedrock agent resource**

An identity provider plus a subject at that provider is how the Anthropic Terraform provider identifies a person in the creator information of a Managed Agents agent on Amazon Bedrock. The identity provider appears in the string `issuer`, while the string `subject` gives the person's subject there. Both are read-only, and together they make up `created_by.person_actor` on the `anthropic_beta_bedrock_agent` resource.